**What to type to start a deal search**

An operations manager is writing a one-page cheat sheet for new analysts at his investment firm. The firm has installed the private-equity plugin from Anthropic's anthropics/financial-services repository, and he wants to list the everyday requests that bring up the workflow for finding targets and contacting their owners.

That workflow is the `deal-sourcing` skill, and its description names the phrases it triggers on:

- "find companies"
- "source deals"
- "draft founder email"
- "check if we've seen this company"
- "outreach to founder"

The phrases cover the skill's three jobs. The first two concern discovering target companies, "check if we've seen this company" concerns looking for existing relationships, and the two founder phrases concern drafting personalized emails. An analyst wondering about prior contact with a target could therefore write "check if we've seen this company" and give its name.